**Which pages Claude Tag receives comments from**

Claude Tag receives page comments only on pages it published from a Slack channel or from a thread in a channel. Two cases fall outside this. One is a page Claude published in a direct message. The other is an artifact that a user published from their own Claude Code session and then linked in Slack. For either of these, the user asks for changes in the conversation where the page was made.